**First time writing the `find` and `read_page` handlers for Claude's browser use tool. What should the output look like so Claude can act on it afterward?**

Tag every element with a reference in square brackets:

```text
textbox "Search docs" [ref_3]
button "Search" [ref_4]
```

With `browser_toolset_20260801` on the Claude API, those tags are how Claude, on any supported model such as `claude-sonnet-5-5`, names elements later. A tag returns to you as a target like `{"type": "ref", "ref": "ref_4"}` on a click, `hover`, `scroll_to`, `form_input`, or `file_upload` call. It can also return as the `ref` parameter of another `read_page` call, which asks for only that element's subtree, so build that narrower read into your handler as well.